The trade-study-report skill in Claude for Manufacturing sets one bar for its decision memo: "It should read like something an engineer would put their name on." Clearing it means the memo states a recommendation, defends it with the evidence and the sensitivity finding, names what didn't make it and why, and is honest about what is still unresolved. The sensitivity finding says whether the result is stable or flips at some weighting. A summary of the arithmetic does not meet the standard.